An online coffee retailer is launching a subscription that renews monthly, promoted by emails, phone calls, a giveaway and an eco-friendly label. The marketing director asks in-house counsel what the pre-launch review will flag.

The launch-review skill in Anthropic's product-legal plugin (claude-for-legal repository) has a consumer / retail / marketing overlay, a list of sector regimes Claude is told to surface before calibrating severity. It names:

- FTC Act § 5
- the Made-in-USA rule
- the Green Guides
- CAN-SPAM
- TCPA (with Shaken/Stir for calls)
- state sweepstakes/promotions law
- auto-renewal law: ROSCA, CA ARL, and NY GBL § 527-a or GOL § 5-903

The New York entry carries a warning. The skill marks NY GBL § 527-a as the consumer provision and GOL § 5-903 as the one for B2B services, and it says to verify which applies. Counsel makes that check, since the review is a draft for attorney review.